**Something else already claimed the work item in my self-hosted Managed Agents setup. How do I process just that one without starting a poll loop?**

Use the single-item method on the SDK's `EnvironmentWorker`, the helper that executes tools for a self-hosted Claude Managed Agents environment. Depending on the SDK language it is spelled `.handle_item()`, `.handleItem()` or `.HandleItem()`. It services one work item that has already been claimed, and it does no polling.

You also don't need a filter for item types. When the work item isn't a session item, the method ignores it and force-stops it itself.

Keep in mind that it never claims anything. Claiming is done by `.run()`, the always-on loop, or by the mid-level poller.